A small agency takes over a bookkeeping assistant from a previous contractor, along with stored conversations that the contractor's account generated. When the agency continues one on Claude Sonnet 5.5, the request succeeds, but the reply seems not to build on the earlier reasoning.

One possible cause is an account rule in the Claude API. A thinking block holds Claude's reasoning from an earlier turn, and your code sends it back with the conversation. The API can drop a block that another account produced if that account is no longer in good standing. The drop doesn't fail the request, and Claude Sonnet 5.5 answers without that block's reasoning.

Since no error signals the drop, the agency should read the response's `input_transformations` field, which lists the thinking blocks that the API dropped or let through.